The head of an AI program at an insurance firm has a recurring problem: the written procedures he can hand to an assistant say how claims work is supposed to go, and he wants something that reflects what his staff really do.

Scribe MCP, listed in the Claude marketplace, is aimed at that gap. According to its listing, connecting Scribe securely gives Claude "a structured record of how your team's work actually gets done, built from real work rather than documentation." The listing calls this record "the info your AI programs are missing". The distinction it draws is about origin: the record comes from real work, not from documentation. These descriptions are the listing's own claims. To give Claude that record, he would connect Scribe through the "Add to Claude" link on the Scribe MCP page.